`REFERENCE.md` is the file in Anthropic's anthropics/claude-desktop-buddy repository that documents the BLE (Bluetooth Low Energy) wire protocol, including Nordic UART Service UUIDs, JSON schemas and the folder push transport. The repository's CONTRIBUTING.md calls the protocol "the stable surface" and names `REFERENCE.md` as the contract. In that description, the ESP32 desk pet firmware in the repository is just one way to honor the contract.